**Coordinator update: what it must contain**

A coordinator is an agent of the `coordinator` multiagent type that lists other agents. In Claude Managed Agents on Amazon Bedrock (beta), changing a listed agent to `{"type": "always_ask"}`, so that calls wait for approval, doesn't reach the coordinator's new sessions until the coordinator names the agent's new version. The update that does this has two requirements. It sends the whole list of agents, because the list is replaced. It also keeps the `version` (C#, Go: `Version`) of each other entry, because an entry without one moves to that agent's latest version.